Hoping to move everyone to the newest build, a fitness franchise's developer sends `{"served_version_id": "latest"}` for the class-scheduling plugin. The server rejects it with `400`.

`POST /v1/organizations/plugins/{plugin_id}` in the Claude Enterprise Plugins API (scope `write:plugins`) wants a concrete version ID. `served_version_id` is required and is the only field that can be updated, so the body must be exactly this shape:

```json
{"served_version_id": "pluginver_01Jd5sK2nQ8wE4rT6yU1iO3p"}
```

A `400` comes back when the field is missing or `null`, when the body contains any other field, or when the value is `latest` or lacks the `pluginver_` prefix.

Two more statuses point to other mistakes. A `404` means the ID is not a version of this plugin; take IDs from `GET /v1/organizations/plugins/{plugin_id}/versions`, whose first item is the latest version. A `403` is returned for a member-owned plugin, since the endpoint changes organization-owned plugins.